**My managed agent needs to write its own MongoDB queries. A handful of predefined tools is too limiting. Options?**

Host the official MongoDB MCP server yourself, put it behind HTTPS, and register it with your Claude Managed Agent as an `mcp_toolset`. The setup is the standard Managed Agents MCP and vault wiring. The Claude Cookbook's MongoDB Atlas fraud-review recipe labels this Path C.

Through the MCP server the agent can query the full MongoDB surface, including `find`, `aggregate` and `$vectorSearch`, where a custom tool would limit it to a fixed set of queries. The cost is a server that you have to run. A host-side custom tool (Path A) needs no standing server and is the recipe's recommended default, so choose Path C when a fixed query set doesn't fit.